**Claude for Government pricing model**

Claude for Government, Anthropic's FedRAMP High offering, is sold as prepaid usage in fixed increments. The purchase comes with a hard not-to-exceed cap. Anthropic charges no per-seat fee for it and sets no minimum number of seats. Buyers obtain the actual pricing by contacting Anthropic's sales team.